**Q: The claude-code-playground code of conduct only lists things people aren't allowed to do, right?**

That's mistaken. The Code of Conduct in the GitHub repository anthropics/claude-code-playground also gives five examples of behavior that contributes to a positive environment:

- Demonstrating empathy and kindness toward other people.
- Being respectful of differing opinions, viewpoints and experiences.
- Giving constructive feedback, and accepting it gracefully.
- Accepting responsibility, apologizing to those affected by one's mistakes, and learning from the experience.
- Focusing on what is best for the overall community, not just for individuals.

These appear under the heading "Our Standards", ahead of the examples of unacceptable behavior.